marketing-strategy-deck is one of the skills in the Claude marketplace plugin Presentations & Slides Design - Automations.app. According to the plugin's listing, it creates actionable presentations for marketing strategy and for campaigns. The listing names four things that these decks are grounded in, which are audience, objectives, channel choices and measurement.